If the value in `settings.environment_id` does not point to any Environment that the organization can reach, the Claude platform treats it as an HTTP 404 error. In the beta Environments API, this case has a details object of type `BetaEnvironmentNotFoundErrorDetails` and is identified by the code `environment_not_found`.

```
error_code: "environment_not_found"
```